**Q: One of our project skills stopped loading in Claude Code. It has a huge header block. Size limit?**

There is one: 64 KB for the frontmatter, the block at the top of the file. Claude Code 2.1.340 (December 8, 2026) changed skills, commands and agents that come from a project or a plugin to not load when their frontmatter is over 64 KB. To confirm the cause, run `/status`, which names the file. Then shrink that file's frontmatter so it is no longer over 64 KB.